# Worked Example: Shipping a 32-bit Upgrade of a Zoom Meeting SDK App

Suppose a developer already packages an x64 Windows app built on the Zoom Meeting SDK and now prepares the next version of an x86 (32-bit) build for users who have an older one installed. The deployment guide in the Zoom plugin for Claude, a partner-built plugin in Anthropic's `knowledge-work-plugins` repository, covers the three points that need attention.

**Adjusting the runtime list.** The developer starts from the x64 list of Microsoft Visual C++ (VC++) runtime DLLs, because the x86 list is almost the same. One file comes off:

```
vcruntime140_1.dll
```

One file goes on:

```
API-MS-Win-core-xstate-l2-1-0.dll
```

Every other name, such as `vcruntime140.dll` and `ucrtbase.dll`, stays on the list.

**Changing the copy step.** The x64 packaging routine removes the SDK's `bin/aomhost` directory, and an ARM64 routine would do the same. That step is wrong for x86. Here the directory stays, and the developer copies the runtime DLLs twice, once into `bin` and once into `bin/aomhost`. Filling only one of the two locations does not meet the requirement.

**Preparing for existing users.** Because people are upgrading from an older version of the app, a cleanup command has to run on their machines before the new version is installed. It needs administrator privileges:

```cmd
cptinstall.exe -uninstall
```

The developer adds it to the upgrade process ahead of the installation step. Running it ensures that someone who had the older package can use the share function normally in the new version.